# Code review: a Claude Code environment script for Google Cloud's Agent Platform

A teammate proposes this script for a team that works with the `opusplan` alias:

```bash
export ANTHROPIC_DEFAULT_OPUS_MODEL='us.anthropic.claude-opus-4-8'
export ANTHROPIC_DEFAULT_SONNET_MODEL='claude-sonnet-4-5@20250929'
export ANTHROPIC_SMALL_FAST_MODEL='<haiku-model-id>'
export CLAUDE_CODE_SUBAGENT_MODEL='haiku'
```

**Line 1.** This ID is the Amazon Bedrock form. Agent Platform, like Microsoft Foundry, takes `claude-opus-4-8`. The value matters to `opusplan`, which uses the Opus variable while Plan Mode is active.

**Line 2.** Sonnet 4.5 has retired on Agent Platform, as it has on Microsoft Foundry, Claude Platform on AWS and Claude Models on Google Cloud (Anthropic managed). Requests to it fail there, background tasks included. Because `opusplan` uses the Sonnet variable whenever Plan Mode is not active, this line affects execution as well as the `sonnet` alias. Check `ANTHROPIC_MODEL`, `--model` and the `availableModels` allowlist for the same model, whatever Claude Code version the team runs.

**Line 3.** `ANTHROPIC_SMALL_FAST_MODEL` is deprecated. Its replacement is `ANTHROPIC_DEFAULT_HAIKU_MODEL`, which sets the model for `haiku` or background functionality.

**Line 4.** The value is valid, since this variable accepts an alias or a full model name. It is only a default for subagents, agent team teammates and workflow agents with no model assigned another way. A per-invocation model wins over it, and so does a definition's `model` field, even when that field is `inherit`. Setting `CLAUDE_CODE_SUBAGENT_MODEL_FORCE` changes that precedence.

The revised script, with the Haiku placeholder still to be filled with a version-specific ID:

```bash
export ANTHROPIC_DEFAULT_OPUS_MODEL='claude-opus-4-8'
export ANTHROPIC_DEFAULT_SONNET_MODEL='claude-sonnet-5'
export ANTHROPIC_DEFAULT_HAIKU_MODEL='<haiku-model-id>'
export CLAUDE_CODE_SUBAGENT_MODEL='haiku'
```

`ANTHROPIC_DEFAULT_FABLE_MODEL` can be pinned in the same way.